**Q: Which data arrangement is meant for protected health information on Claude in Microsoft Foundry: Legacy ZDR, HIPAA readiness, or both?**

HIPAA readiness. When an organization handles protected health information (PHI) and calls Claude through Microsoft Foundry, that is the arrangement to use, and legacy zero data retention (Legacy ZDR) isn't needed alongside it.

Its coverage has limits, though. Claude Code used through Microsoft Foundry falls outside HIPAA readiness, so PHI has to stay out of those sessions. Other exclusions exist as well, and Anthropic lists them under "What HIPAA readiness does not cover." Read that list before any PHI goes into a request.